**Separating text replies from tool-sent messages in Claude Code telemetry**

What Claude says to a user in Claude Code can arrive as text in an API response or as a message sent by calling a tool. One OpenTelemetry event type covers both. A record without `tool_use_id` is a text reply: it follows an API request that returned text content and contains nothing but the text blocks of that response. A record with `tool_use_id`, available from Claude Code v2.1.332, is a tool-sent message. Both are logged under the name `claude_code.assistant_response`.